**Q: My self-hosted Managed Agents worker runs every session's tools in one process. Can I give each session its own container?**

Yes, but not with the always-on loop. In a Claude Managed Agents self-hosted environment, where tool execution happens on your infrastructure, `EnvironmentWorker.run()` both polls Anthropic's work queue and executes tools inside the same process. For one container per session, split those jobs. Write a thin orchestrator around the mid-level work poller, an SDK helper that claims queued work and yields each claimed `work` item to your code. The orchestrator runs no tools. Whenever the poller yields a session item, it starts a fresh container, and the worker inside that container services the session.